**Reader's Guide: Matching a Leader's Question to Anthropic's Enterprise Agent Guide**

Anthropic's guide "Building AI agents for the enterprise" addresses several distinct problems. The questions below point to the material that fits each one.

**Why has one AI deployment stalled when others keep building on themselves?** The guide explains why some deployments compound while others stall, and how to overcome what it terms the "agentic thinking divide."

**How should employees be trained?** It offers best practices for upskilling staff with AI that reflects how the organization actually works.

**Can a heavy process be shortened while people stay involved?** Examples show organizations compressing information-dense processes without giving up human-in-the-loop judgement and expertise.

**Is AI only a way to cut spending?** One part gives guidance on building new product capabilities that generate revenue rather than only reducing cost.

**Does each team need its own custom build?** The guide covers how Claude Cowork, Anthropic's product, can bring agentic AI capabilities to every team without a custom build for each one.

**How is a rollout planned?** A six-month deployment framework for Claude Cowork is included.

In the April 30, 2026 article introducing the guide, Anthropic stated that the companies with the biggest AI returns are deliberate about three things: how they teach AI to employees, where they apply it, and what they build next.